Being ready to sign Claude Enterprise members out (a beta Admin API capability) starts with having keys in place ahead of time. One key doesn't cover linked organizations: every organization's primary owner creates a separate one, because a key for member writes is confined to the organization it came from. The scope for the sign-out itself is `write:members`. If the workflow begins from an email address, add `read:members` so that a single key handles the lookup too.